**Raw leaf parsing: two rejection checks**

Raw leaf entries are the stored bytes for individual events in the Access Transparency transparency log (beta), available for example in an entry bundle, a run of consecutive entries served by the Claude Compliance API. A verifier that reads them applies two checks and rejects an entry that fails either:

- The first byte is a version byte that the verifier knows.
- The leaf's `type` is `anthropic_access` or `cmek_preserve`.